Reservations for a campground network sit on an internal server that expects a bearer token. After setting up an encrypted route from Claude to that server, the developer dropped the token from his request, assuming the route would vouch for Claude.

An MCP tunnel on Claude Platform (research preview) does not do that. It carries encrypted traffic to a private Model Context Protocol (MCP) server but does not authenticate to it, and this holds for both Claude Managed Agents and the Messages API. The server's own authentication, whether OAuth or a bearer token, is independent of the tunnel.

He should supply the credential just as he would for any other MCP server. In a Messages API request, the MCP connector provides an `mcp_servers` option for authenticating to the upstream server: `authorization_token`. The tunnel-specific part of the request remains only the `url`.